Someone presenting from Claude Desktop, or reading a response without giving any input, counts as idle after 10 minutes, so an update restart can follow although a Claude window is in front. The user gets a notification a minute ahead, and the restart is put off by input, by device tasks or by unsaved work. These rules describe the third-party (3P) managed-configuration key `autoUpdaterIdleRestartHours`, available from version 18.57950.0.